**Q: For Claude for Office telemetry, `otlp_endpoint` takes the full traces URL ending in `/v1/traces`, right?**

No, give it the base URL. In a bootstrap response (the per-user JSON that your hosted endpoint returns to the Claude for Office add-in), `otlp_endpoint` is the base HTTPS URL of an OpenTelemetry collector that you operate. The add-in appends `/v1/traces` itself and posts OTLP/HTTP.

```json
"otlp_endpoint": "https://otel-collector.your-domain.com",
"otlp_headers": "Authorization=Bearer <collector-token>"
```

The companion key `otlp_headers` uses the standard `key1=value1,key2=value2` format. The collector must also allow CORS from the add-in origin, `https://pivot.claude.ai`, because the add-in runs in a browser.